The Claude for Microsoft 365 add-ins (Excel, PowerPoint, Word, and Outlook) have their inputs and outputs deleted from Anthropic's backend within 30 days of receipt or generation. Exceptions are outlined in Anthropic's privacy article "How long do you store my organization's data?". Custom data retention settings that an organization may have set are not inherited by the add-ins.